**Finance gave me a monthly request count for our Claude API service. No logs, no timestamps. Is there a formula for a ballpark cache hit rate?**

There is. Model the traffic as Poisson arrivals: hit rate ~ `1 - e^(-lambda·TTL)`, where lambda is requests per second and TTL is the prompt-cache lifetime, in seconds so the units match. In Python:

```python
import math

def poisson_hit_rate(requests_per_second, ttl_seconds):
    return 1 - math.exp(-requests_per_second * ttl_seconds)
```

When lambda times TTL equals 1, the formula gives about 63%; at 3 it gives about 95%. This is an approximation for the case where only aggregate volume is known. If request timestamps turn up later, simulate hits from the actual gaps between them instead. Both approaches beat comparing the average gap to the TTL.